**A resumed session has lost its files and tools**

When an older Claude Managed Agents session (beta) resumes in a fresh sandbox, without the files and tools from before, check the sandbox's age. The clock starts at sandbox creation and runs for 30 days regardless of use, so even a session that worked every day loses the state at that point, with no way to recover it. To guard against this preservation limit, direct the agent to save anything important to outputs while the sandbox is still under 30 days old.